The effort level on the Claude API determines how many tokens Claude spends across an entire response. How often Claude thinks, and how deeply, is one portion of that spending, so effort reaches further than thinking alone. Thinking is a different concept: it is the work Claude carries out before it gives an answer. The two names are not interchangeable, even though effort influences thinking.